The number 10,000 appears twice in the rules for on-demand tool discovery on the Claude API. It caps how many tools a single request may mark with `defer_loading: true`, the setting that holds a definition back until Claude finds it. It is also the highest value that Claude can give `limit`, an integer in its search input that starts at 1 and sets how many matches come back. When `limit` is absent, no more than 5 tools return from one search. Both caps belong to the tool search tool.